**When a role was made and last changed**

To tell when an organization's role came into being or was most recently updated, read the two times that the Claude Compliance API attaches to it. They follow RFC 3339, for instance `2025-03-12T18:22:41.123456Z`, but a parser must also accept null in place of either one. In the List Compliance Roles response (`GET /v1/compliance/organizations/{org_uuid}/roles`), the creation time is `created_at` and the last-updated time is `updated_at`.